**`session.thread_status_running` as the signal to interrupt again**

A `session.thread_status_running` event that is newer than your last interrupt means a session on a self-hosted Claude Managed Agents server isn't settled yet. After each `user.interrupt`, wait a few seconds, read the status, and list events with `order` (`Order` in C# and Go) set to `desc` for newest first. Keep interrupting and checking until the session is `idle` with no such newer event. You can also stop when it is `idle` and its newest `session.status_idle` event has `stop_reason.type` `budget_reached`.